When the role of a message is known as the code is written, PHP code for Claude API version `2026-10-21` expresses it through the choice of class. The old entry points `(new MessageParam())->withContent()` and `MessageParam::fromArray()` fail with "Call to undefined method". Both methods should be called on the class for the role, which fills in `role` itself. For a user turn that class is `UserMessageParam`:

```php
// Before
MessageParam::with('Hello, Claude', 'user');

// After
UserMessageParam::with('Hello, Claude');
```